A command-line tool that drafts commit messages grabs the first item of each reply and prints its text. Since the move to Claude Opus 5.6, the first item sometimes isn't the commit message at all.

A Messages API response holds a list of content blocks in `response.content`, and each block has a type. With Claude Opus 5.6, `thinking` blocks can come before the `text` blocks, so position is an unreliable guide. The tool should loop over the blocks and select by type, as in this Python SDK code:

```python
client = anthropic.Anthropic()

response = client.messages.create(
    model="claude-opus-5-6",
    max_tokens=4096,
    messages=[{"role": "user", "content": "Write a commit message for this diff: ..."}],
)

for block in response.content:
    if block.type == "text":
        print(block.text)
```

The loop prints the answer whether or not a `thinking` block leads the list.